**Measured run costs of the daily-brief quickstart**

The daily-brief quickstart, a Claude Managed Agents example in anthropics/claude-quickstarts, reports costs from its authors' tests. On a busy day, defined as two channels and two repositories with around 140 messages and 25 pull requests between them, a run cost about $1.50 on Claude Opus 5 and about $1.00 on Claude Sonnet 5. A run that found every source unreadable cost $0.15 to $0.30. The tests were run before the default model moved to Claude Sonnet 5.5, so the README tells users to check their own costs, which `scripts/run.sh` prints.